**What's the exact command that creates the config file for the self-hosted Claude Managed Agents Compose stack, and do I run it before every start?**

Run it only when you have no `.env` yet. Compose reads the stack's secrets from a `.env` file beside `docker-compose.yml`, and if one exists from an earlier run, you keep it and skip the command. For a first setup, run this in the release archive's `compose` directory:

```bash
(umask 077; set -C; cat > .env) <<EOF
CMA_PG_USER=cma_server
CMA_PG_PASSWORD=$(openssl rand -hex 32)
ANTHROPIC_API_KEY=sk-ant-...
CMA_SERVER__API_KEY=$(openssl rand -hex 32)
CMA_STORE__CREDENTIALS_ENCRYPTION_KEY=$(openssl rand -base64 32)
EOF
```

Afterwards, open the file in an editor and replace `sk-ant-...` with your Claude API key.